A regional newspaper wants its Claude Platform agent to compile a digest every morning. The developer already defines the agent with the Anthropic Terraform provider (`anthropics/anthropic`). Now they search the provider for a resource block that represents one run of the agent, planning to have a timer reapply the configuration daily.

No such block exists. A run like this is a session, and sessions aren't resources in the provider, so a configuration can't declare one. To start sessions on a schedule, use a scheduled deployment instead. A deployment names its agent through its `agent` argument.

When a session is needed outside a schedule, Terraform can supply the inputs. Output the agent's `id` and the `environment_id` from the configuration, then pass them to the SDK's method for creating a session.